Noor has just joined a team whose React Native app hosts virtual museum tours. A log mentions `RNZoomSDK`, a name she cannot find among the screens she has been editing, and she wants to understand what lies between a button tap and the phone's own meeting code.

The partner-built Zoom plugin for Claude, in the anthropics/knowledge-work-plugins repository, describes the Zoom Meeting SDK React Native integration as a chain of layers. The React UI comes first and leads to `ZoomSDKProvider`. The provider leads to the JS wrapper, `ZoomSDK.ts`. The wrapper leads to the native bridge, `RNZoomSDK`. The bridge ends at the platform's own SDK, which is MobileRTC on iOS and ZoomSDK on Android.

The name in Noor's log is thus the native bridge, one layer below the JavaScript wrapper and one above the platform SDKs.